**Publish event, artifact ID begins with `cart_`, no title. How do I get the name?**

A `claude_published_artifact_id` starting with `cart_` marks a Code Artifact. Since the deprecated `title` field on the Compliance API's `claude_artifact_published` activity is no longer populated, look the title up yourself:

1. Find that artifact in List Code Artifacts.
2. In its `versions`, pick the entry whose `id` equals the activity's `claude_artifact_version_id`.
3. Read that entry's `name`, which is the title.

This works only while that version is still retained, and it stops working once the artifact is deleted. If the `name` you find is identical to the version id, the title is no longer kept. The activity may also lack `claude_artifact_version_id` when the publish isn't linked to an artifact version.